"Recording Pipeline (Webhook -> Download -> Store)", an example in the Zoom plugin in Anthropic's knowledge-work-plugins repository, warns about timing. Among its common pitfalls it lists "Assuming recording is available immediately after meeting ends (processing delays)." The end of a Zoom meeting therefore does not guarantee that its cloud recording is ready to fetch. In the example's own steps, the app fetches recording files when a recording-related webhook such as `recording.completed` arrives.